**What should I settle before letting an eval hill-climbing loop edit my repo?**

*I have a Claude-powered app and an eval, and I want Claude to iterate on it with `/claude-api hillclimb`. I'd rather not babysit it. What gets agreed up front?*

Hill-climbing means repeatedly running a fixed eval, reading the failures, changing something and rerunning. Before the loop touches any file, you approve a plan with three pieces:

1. A scope table showing what may and may not change.
2. A decision on who applies each round's change.
3. A short paragraph describing how the loop will be run.

You should get this plan by default, without requesting it, and the loop needs your clear yes. Having approved it, you can let the loop run without looking in every twenty minutes.